**Q: A coworker told me Claude Code 2.1.69 brought voice input up to ten languages. Is that the right number? I'm hoping Czech is one of them.**

Ten is the number of languages that were added, not the total. Claude Code 2.1.69 added voice STT (speech-to-text) support for 10 new languages, which brought the total to 20. Czech was among the additions. The full list of new languages in that release was Russian, Polish, Turkish, Dutch, Ukrainian, Greek, Czech, Danish, Swedish and Norwegian.